A Zoom App can share state among meeting participants without running any server by having its instances message each other directly. Every participant connects through `zoomSdk.connect()`, the `onConnect` event fires to mark the link to other instances, and `zoomSdk.postMessage()` delivers state to all of them. In the Zoom plugin's guide to Collaborate mode, this serverless approach is Pattern 2, named SDK Message Passing:

```javascript
// All participants connect
await zoomSdk.connect();

zoomSdk.addEventListener('onConnect', () => {
  console.log('Connected to other instances');
});

// Send state to all connected instances
async function broadcastState(state) {
  await zoomSdk.postMessage({
    payload: JSON.stringify({ type: 'state-sync', data: state })
  });
}
```